**What the Aqua plugin includes**

Aqua, a staged project workflow plugin in the Claude plugin marketplace, shows six named components under "What's included": `aqua`, `aqua-adapt`, `aqua-agents`, `aqua-deploy`, `aqua-discover` and `aqua-feature`. The first is the workflow's entry point and router, and each of the other five is tied to a numbered AQUA stage. The listing also shows a `PreToolUse` hook, which it describes with the words "Runs before a tool call".